**A successful response can hide a reasoning misconfiguration**

Error monitoring won't catch one mistake in a Claude API tool loop. The request that returns a tool result succeeds, yet it was served with thinking off, cached messages missed, and thinking blocks that would have made the turn invalid may have been stripped. These symptoms together can point to code that sent a different `thinking` setting with the tool result than it sent with the request that produced the tool call. Inspecting the response for `thinking` blocks shows whether Claude thought.